**When a query's tool cycle ends**

A single query can need several rounds of tool use before there is an answer to show. In the Ruby client of the Model Context Protocol (MCP) "Build an MCP client" tutorial, each round has Claude pick tools, the client run them on the MCP server, and the results travel back. A reply from Claude containing no tool call finishes the process, and the user sees the natural language response. If no such reply arrives first, the rounds stop at the limit held in the constant `MAX_TOOL_TURNS`.